**How do I name the attribution Project in a Claude Code settings file? `CLAUDE_CODE_ATTRIBUTION_PROJECT` under `env` isn't doing it.**

Use the `attributionProject` settings key, which is the way to name a Project from a settings file. The environment variable `CLAUDE_CODE_ATTRIBUTION_PROJECT` is one that Claude Code reads from the launch environment only, that is, the environment of the shell or job that starts `claude`. Claude Code ignores it in the `env` block of every settings file, so moving it from project settings to user or managed settings won't help. This requires Claude Code v2.1.305 or later.

You have two working routes: set the variable in the environment before launching Claude Code, or put `attributionProject` in a settings file as its own key.